A startup making an infrastructure-config generator has not yet chosen where to get Claude. Its prototype depends on long YAML files appearing in the editor as Claude writes them into a tool, and the founder wants to know which providers keep that option open.

What the prototype needs is fine-grained tool streaming, which passes tool input to the client with no server-side buffering or JSON validation. Seven platforms offer it through the Messages API:

- Claude API
- Amazon Bedrock
- Amazon Bedrock (bedrock-runtime)
- Claude Platform on AWS
- Claude Models on Google Cloud (Anthropic managed)
- Claude Models on Google Cloud (Google managed)
- Microsoft Foundry

To use it, set `eager_input_streaming` to `true` on the user-defined tool and enable streaming on the request. The client has to tolerate partial or invalid JSON, including a parameter cut off by a `max_tokens` stop.